# Decision guide: Claude Opus 5.6 or Claude Opus 5.5 on Agent Platform

Anyone running Claude Code through Google Cloud's Agent Platform (formerly Vertex AI) faces a choice about the Opus model. The default, Claude Opus 5.6, is a Covered Model, and it carries a data sharing requirement: prompts and responses go to Anthropic, where they are kept for 30 days or longer, unless the project has been confirmed for zero data retention.

| Situation | What to do |
| :- | :- |
| Anthropic or Google confirmed that the project can use Opus 5.6 with zero data retention | Use Opus 5.6; the sharing requirement doesn't apply |
| Unconfirmed, and sharing is acceptable | Open the Claude Opus 5.6 page among Google's Claude on Google Cloud models and follow its data sharing step for each location you use |
| Unconfirmed, and you need zero data retention | Move to Opus 5.5 with the steps below |

An unconfirmed project that calls Opus 5.6 without data sharing gets a 403 error saying it `requires data sharing`.

For the third row, the order matters:

1. Projects with Cyber Verification Program access ask their account team before changing data sharing or **Enable advanced AI capabilities**.
2. Turn both settings off in every location you use, for Opus 5.5 and for any other model your sessions use, such as auto mode's classifier model.
3. Get confirmation from your Anthropic account team that zero data retention is in effect in the project for all of those models.
4. Set the model to `claude-opus-5-5`.

Step 4 alone is not enough, since Opus 5.5 requests can be stored while either setting is on for that model. Stay on `claude-opus-5-5` until the account team confirms that the project can use Opus 5.6 with zero data retention.